**I'd like to record why each grading round ended the way it did, plus token counts and a timestamp. Does Claude Managed Agents expose those for outcomes?**

All of that is on `span.outcome_evaluation_end`, the event that Claude Managed Agents (beta) emits when the grader finishes scoring an iteration against your rubric. The `explanation` field is text describing the result, such as "All 12 criteria met: ...". The `usage` object has four counts: `input_tokens`, `output_tokens`, `cache_creation_input_tokens` and `cache_read_input_tokens`. The event also has its own `id` and a `processed_at` timestamp. In Python, with the event held as a dict:

```python
usage = event["usage"]
print(event["id"], event["processed_at"], event["explanation"])
print(
    usage["input_tokens"],
    usage["output_tokens"],
    usage["cache_creation_input_tokens"],
    usage["cache_read_input_tokens"],
)
```